**What remains after deleting the application-data directory**

Deleting the application-data directory of Claude Desktop on third-party (3P) leaves live artifacts (interactive pages) and scheduled-task instructions in place. The app writes these items elsewhere, to a location in the home directory that users can open and browse themselves. On a legacy install, that location is `~/Documents/Claude/`. Otherwise it is `~/Claude/`.